**Cost per completed task as the basis for model decisions**

Cost per completed task, rather than price per token, is the figure to compare when picking a Claude model or moving from one to another. The same measure applies to version upgrades, because a newer release may push task cost up or down. Most upgrades lowered the cost per solved task in Anthropic's coding tests, but those results are internal and directional. Run the newer version on your own tasks before committing to the switch.